An Argo CD user troubleshooting a Claude Enterprise MCP tunnel will meet steps with no Argo CD variant, and so will anyone deploying with `kubectl apply` or Kustomize. In those places the Helm instructions apply. Adjust them if you gave the install its own name, replacing the default everywhere it occurs. Except where a step states differently, those commands are written for `values.yaml` and the default name, `mcp-tunnel`.